# The life of a setup token in a Claude Enterprise MCP tunnel

A setup token is a credential that an Owner creates in claude.ai. It lets the tunnel stack's setup component add a certificate authority (CA) to an MCP tunnel through the tunnel certificate API, which is in beta. Only the **Setup token** certificate option uses one. On Kubernetes it passes through four stages.

**Stored.** The engineer puts the token in a Secret named `tunnel-setup` before the install. On Argo CD, this Secret can't be part of the Application's manifests, because setup runs ahead of the moment when Argo CD applies them.

**Spent but still powerful.** Once setup passes, the running install has no further use for the token. Its power doesn't end there, however. Anyone holding it can still add a CA to the tunnel or revoke one, right up until the token expires or is revoked. For that reason, revocation should follow immediately after setup passes.

**Removed.** Removal has a cluster half and a claude.ai half. The cluster half comes first:

```bash
kubectl -n mcp-tunnel delete secret tunnel-setup
```

The token survives this deletion. It stops working when an Owner revokes it under **Setup tokens** on the tunnel's page.

**Accounted for.** Revocation doesn't undo what the token did, so any CA that it added remains listed on the tunnel. The engineer prints the CA fingerprint of each install of the tunnel, and the Owner checks those against **Certificates** on the tunnel's page.

The revoke-and-compare steps run once per setup token. A tunnel that never had a setup token created for it skips them.